Devon is building a terminal assistant for a property-management team and has sketched a dozen methods for the class that talks to his tool server. Before writing them all, he wants to know the minimum that lets Claude find out what the server offers and get something done with it.

For a Model Context Protocol (MCP) client, the Python example in the Claude Academy course on Claude with Google Cloud's Vertex AI implements two essential functions. `list_tools` gets all available tools from the MCP server. `call_tool` executes a specific tool on the MCP server. These match the two ways the example's CLI code interacts with Claude: it sends Claude the list of tools, and it runs whichever tool Claude decides to use. Devon can start his custom client class with these two methods.